An accounting assistant collected on-chain data for a wallet in Tres Finance yesterday, and today her manager asks her to do it again. She hesitates, worried that every transaction will land in the ledger twice. The `tres-data-collection-commit` skill in the TRES Finance plugin for Claude Code addresses this under the heading of idempotency, meaning that an operation can be repeated safely.

A commit is the data collection run that fetches balances and, in full mode, transaction history for onboarded wallets. Re-running a commit on the same wallet is safe, because Tres deduplicates transactions by on-chain identifier. A transaction that a second run encounters again is recognized by that identifier rather than recorded as a new one. She can ask Claude to run the commit again and confirm the summary as usual.